# Retention and human access for Claude Science desktop app data

The Claude Science desktop app is client-side software that runs on an organization's own computers and calls Claude models provided by Anthropic. Access to the standalone app ended on December 16, 2026 (January 8, 2027 for Enterprise), and Claude Science is now in Claude. The rules below describe data that the desktop app sends to Anthropic.

Each time Claude responds, the app sends a request carrying the conversation so far, and Anthropic keeps these requests as model-call logs. For Team and Enterprise organizations, the Data Processing Addendum governs how Anthropic processes what it receives, and the data is encrypted both at rest and in transit. How long model-call logs last is set by Anthropic's commercial data retention policy. That policy keeps two kinds of content longer: material flagged by automated trust and safety systems, and material the law requires Anthropic to retain.

Some models are designated Covered Models. A request to one of them is retained for 30 days in support of Anthropic's safety work. Feedback submissions follow their own feedback terms instead.

Retention doesn't mean open access. A person at Anthropic can review model-call logs, published skills, or Compliance API transcripts only for a specific reason, such as examining content that automated safety systems flagged, responding to a security incident, or meeting a legal obligation. The review goes through a controlled path that is logged and limited to personnel whose role requires it, and content examined this way isn't used to train Claude models. Feedback that a member chooses to send is handled separately.

Access Transparency records don't extend to the Claude apps, and Claude Science is one of those apps.